The LaTeX editor in Claude Science opens in different ways depending on the plan. On Pro, Max, Ultra and most Team plans, a `.tex` file that Claude sends in a chat opens directly in an editor. On Enterprise plans, or whenever the file opens with an **Edit** button, you select **Edit**, make your changes, and select **Done**. Team and Enterprise plans need **Artifacts** turned on for the editor.